`managed-agents-2026-04-01` is the value that `ant`, the command-line interface for the Claude API, places in the `Anthropic-Beta` header when it runs `ant beta:agents list`. Agents are in beta, and commands under the `beta:` prefix attach the beta header appropriate to their resource automatically. The `--beta <header>` flag is needed only to override that default, for example to opt into a different schema version.

```text
Anthropic-Beta: managed-agents-2026-04-01
```